An old desktop program that exposes no API can still be operated through its screen, mouse and keyboard. Claude can work this way, looking at screenshots and issuing mouse and keyboard actions, which lets it drive whatever application a person could. The approach also covers visual checks and workflows that move between multiple desktop apps, where narrower tools fall short. Claude Platform offers this full-desktop operation as the computer use tool.